A film distributor's help-center author needs an article explaining why certain employees' saved Claude directions show as blank in an internal viewer. The viewer reads the Compliance API's `GET /v1/compliance/organizations/{org_uuid}/user_preferences` endpoint (beta, Claude Enterprise only).

That endpoint withholds both `conversation_preferences` and `cowork_global_instructions` for a member who did any of these:

- Chose to start fresh in a domain claim. Such a claim asks people either to move their personal account's data into an organization or to start fresh without it.
- Missed the deadline for responding to a domain claim.
- Started moving personal account data into an organization before September 1, 2026 (UTC). This counts with or without a domain claim, and even when the move never finished.

The distributor's own records may not explain a case, since the claim or move can involve any organization, including one outside its parent organization.